**Our convention is to name Helm releases after the team, like `payments`. Fine for the Claude Enterprise MCP tunnel chart?**

Not on its own. The release name has to contain `mcp-tunnel`. This is the command that installs the stack and then checks the rollout:

```bash
helm install mcp-tunnel \
  oci://us-docker.pkg.dev/anthropic-public-registry/charts/tunnel:<chart-version>@<chart-digest> \
  -n mcp-tunnel \
  -f values.yaml &&
  kubectl -n mcp-tunnel rollout status deployment/mcp-tunnel
```

Substitute the chart version and digest that you verified. If your team wraps this in a script that supplies the digest, have the script halt when the value comes through empty. Given an empty digest, Helm installs whichever chart the registry serves, which may not be the one you checked.